**Sending several Message creation requests together in the Claude API**

To submit Message creation requests as a group, a Claude API caller creates a Message Batch. Once it exists, the batch can be polled for completion with `GET /v1/messages/batches/{message_batch_id}`, and it may be canceled any time before processing ends. The operation that makes the batch in the first place is Create a Message Batch, which uses the POST method on this path:

```
POST /v1/messages/batches
```